**Test runner first, then a restart and a new session**

An operator of Claude Code self-hosted runners (a public beta for Team and Enterprise plans) who needs to delete a variable to restore auto mode's server-side review should begin with the test runner, the single runner started in a test environment and set up like the fleet. After the variable is gone, that runner gets restarted and a new session repeats the test. The result appears in the log's `auto mode server check` line, which previously said `off`. Runner and session both need v2.1.341 or later, and the line may be reworded between releases.